**How to prepare Okta for Claude API Workload Identity Federation**

Workload Identity Federation (WIF) exchanges an Okta-issued JWT for a short-lived Anthropic access token. The Okta side needs a service application and a custom authorization server, either the default one or a new one. Navigation varies with your org configuration and admin console version, and these steps follow one common path.

1. In the Okta Admin Console, create an app integration of type **API Services** (OIDC, machine-to-machine). Record the generated Client ID.
2. Choose how the app authenticates. **Public key / Private key** (`private_key_jwt`) gives a keyless setup: you register the workload's public JWK and store no shared secret. A client secret also works if your environment can hold one securely.
3. Check the app's Demonstrating Proof of Possession (DPoP) requirement. You might need to disable it for the example token request, which posts `grant_type=client_credentials`, a scope and a signed `client_assertion` to the issuer's `/v1/token` endpoint. Confirm that the production setup meets your organization's security requirements.
4. On the custom authorization server, set the audience to `https://api.anthropic.com`. Issued tokens then carry it as the `aud` claim, which Anthropic validates against this fixed value.
5. Make sure at least one scope exists that the app can request, for example `anthropic.access`. A `client_credentials` request without a granted scope is rejected by Okta.
6. Add an access policy with at least one rule permitting the service app to request that scope.

Custom claims are optional. Configure them on the same authorization server if you plan to match on them.